**Q: I want to stop an AI agent from touching files and websites it shouldn't. That means putting it in a container if I use Anthropic's sandbox tool, right?**

No container is required. Anthropic Sandbox Runtime, whose command is `srt` and whose code lives in the GitHub repository anthropics/sandbox-runtime, is a lightweight sandboxing tool that enforces filesystem and network restrictions at the operating-system level. It relies on native OS sandboxing primitives, such as `sandbox-exec` on macOS and `bubblewrap` on Linux, together with proxy-based network filtering. Agents are only one of its targets: it can also sandbox local MCP (Model Context Protocol) servers, bash commands and arbitrary processes.